"Page Budget & Cut Order" in S&P Global's tear-sheet skill (anthropics/financial-services) caps the IB/M&A tear sheet at two pages, with no spill onto a third. Overlong content is cut in this order, each cut finished before the next:

1. Omit the Ownership Snapshot entirely.
2. Cut Comparable Sector Transactions, keeping the company's own M&A.
3. Compress Business Relationships to the top 3 competitors plus the top 2 each of suppliers, partners and customers, with parenthetical-only descriptors.
4. Merge Net Debt/EBITDA from Capital Structure into the Financial Summary as a single row.
5. Reduce Trading Comps to 3 peers.